Captions for a stock-photo marketplace are written by Claude as uploads arrive. One morning a teammate withdrew Anthropic's permission to use the company's encryption key, and two hours later someone put it back. New uploads get captions again, but those from the gap remain blank, and the developer is waiting for them to fill in.

They won't fill in without help. The Claude Platform workspace relies on a customer-managed key (CMEK), held in the marketplace's own key management service. If the key has taken effect and is then revoked or disabled, requests can succeed for up to an hour and fail after that. Re-enabling the key, or restoring Anthropic's access, is the fix, but requests that failed in the meantime aren't retried.

The developer finds the uncaptioned uploads and sends those requests again. CMEK is offered through Enterprise Frontier Safeguards (beta) or Enterprise Data Controls.